Writing a small shell helper, Yuki would like to pass a plain word such as on or off from a variable without building nested JSON. She also needs to know what shape to parse when the reply arrives.

The Claude API's Update Compliance Settings endpoint, `POST /v1/organizations/compliance_settings` (beta), accepts both styles for its `state` body parameter, which turns the Compliance API on or off. The object form looks like this:

```json
{"state": {"type": "enabled"}}
```

The string shorthand can take its place:

```json
{"state": "enabled"}
```

The value `disabled` works in either style too. The response does not mirror the request's style: it always returns the canonical object form. Yuki can send the short string, but her parser has to read `type` inside the `state` object and never expect a bare string back.